**Custom connectors in Claude: availability and caution**

Custom connectors link Claude to a remote MCP server that a user adds, in addition to the connectors listed in the Connectors Directory. They're available on Claude, Cowork, and Claude Desktop for users on Free, Pro, Max, Ultra, Team, and Enterprise plans. Free users are limited to one. Because custom connectors can reach services that Anthropic hasn't verified, connect only to servers from trusted organizations and review authentication permissions carefully.